Two memory problems hit a genealogy research assistant in one week. On Tuesday the agent visibly failed to edit a shared reference file of surnames. On Thursday its own findings were not saved, and the conversation showed no sign of trouble. The developer wonders why only one surfaced.

Self-hosted workers in Claude Managed Agents (beta) report memory store failures in different places depending on their kind. Tuesday's case was a write to a read-only memory store; the write was refused, and the agent received a tool error. Thursday's case was a sync failure. The worker, which is the process running the session on your host, writes a sync failure to its log and does not report it to the session. Catching that second kind means monitoring the worker's log.